During a design review for a music-lesson scheduling assistant, someone asks how the team would learn that its Amazon S3 bucket had quit receiving data from Anthropic. The proposed alarm reads a single true-or-false health flag.

That isn't enough for customer-owned storage with Enterprise Frontier Safeguards (EFS, in beta). The Admin API reports `healthy`, whether the bucket passed its latest check, and `last_checked_at`, when that check ran. These fields shouldn't be relied on alone. A daily check that reaches no result leaves them untouched, so a broken bucket can still report `healthy` as `true`.

The way to notice a failure is to look in the bucket itself. While the assistant is sending requests, the team watches for new objects under `slab/` or `safeguards-data/slab/`. The alarm should fire when requests are going out and nothing new is arriving there.